A platform engineer at a bank's software subsidiary maintains a typed HTTP client in which every header must be declared as required or optional. She is adding a method that fetches one record of messages Anthropic flagged, and she needs to know which Anthropic headers the call accepts.

The call is the Claude API's beta Get Review Case endpoint, `GET /v1/compliance/review/cases/{case_id}`, which reads a single compliance review case. It accepts two headers, and both are optional. The first, `anthropic-version`, is a string. The second, `anthropic-beta`, is an array of AnthropicBeta values. In her client, both can be marked optional, with a string type for one and an array type for the other.

Setting the version in curl looks like this:

```bash
-H 'anthropic-version: 2026-10-21'
```

Authentication is separate from these two headers: the endpoint can be called with an Admin API key that has the `read:compliance_review_cases` scope.